A resumption token in Resumable Messages (beta, Claude Messages API) is the value a client sends to continue a stopped turn, and it has a limited lifetime. It expires 24 hours after the response that returned it. One kind of token lasts far less time: an `available_on_other_model` token expires after 5 minutes. A client that stores tokens for later use therefore has to account for which kind it holds.